Growth of 120% week over week in monthly recurring revenue, or MRR, is the business figure Anthropic reported for one of its Claude Platform customers. The period covered begins at the product's launch, which the company's CEO, Jaleh Rezaei, said Claude Opus had enabled. That customer is Mutiny, a North American startup whose AI agents create customer-facing assets for go-to-market teams.